**Q: I'm implementing MCP Events webhooks on the server side and want to survive restarts cleanly. Do I need to write endpoint verification results to my database, or is memory enough?**

It depends on whether you persist subscriptions. In the MCP Events extension (SEP-3415, created 2026-10-05, Final), the record that a callback URL has proven its intent to receive deliveries is in-memory, TTL-scoped soft state, like the subscription itself. After a restart, the server simply verifies again on the next `events/subscribe`.

The exception is a server that persists no-expiry subscriptions across restarts. It MUST persist their verification status alongside them. Such a subscription resumes delivery without a resubscribe, so no later handshake will happen, and the stored record exists only because verification succeeded in the first place.